Picture a `get_weather` function that Claude asks to use partway through a conversation on the Messages API. Something has to spot that request, execute the function, return the output to Claude, call the API again, and keep going for as long as Claude asks for more tools. That repetition is the agentic loop, and seven Claude SDKs (Python, TypeScript, Java, Go, Ruby, PHP, C#) automate all of it with a beta helper called the tool runner.